# Decision Guide: Two AWS Providers and Two Google Cloud Providers

Claude Desktop on third-party (3P) routes model inference through a provider you configure. Four of the options have similar names: Amazon Bedrock, Claude Platform on AWS, Google Cloud's Agent Platform, and Claude Models on Google Cloud (Anthropic managed). They differ in who receives conversations and in how the location of inference is controlled.

**Can conversations go to Anthropic?** On Claude Platform on AWS and on Claude Models on Google Cloud (Anthropic managed), they do. Users' conversations are sent to Anthropic and fall under Anthropic's Commercial Terms of Service.

**Must AWS be the sole data processor?** Choose Amazon Bedrock. Claude Platform on AWS does not meet that requirement.

**Are you on Claude Platform on AWS and want inference in the United States?** Picking an AWS region for the workspace does not achieve this, because the region sets only the address that Claude Desktop calls. Use the workspace's default inference geography setting instead. For Claude 4.6 and later models, set it to `us` and allow only `us`.

**Do you want to select an inference region on Google Cloud?** Choose Google Cloud's Agent Platform. On Claude Models on Google Cloud (Anthropic managed), every workspace has `global` as its default inference geography, and the setting is read-only.

| Need | Provider |
| - | - |
| AWS as sole data processor | Amazon Bedrock |
| US inference on Claude Platform on AWS (Claude 4.6 and later) | Keep it, set the default to `us`, allow only `us` |
| A selected inference region on Google Cloud | Google Cloud's Agent Platform |